Statelessness is the default mode of the Claude Messages API: a request has to contain the full conversation history, since the API isn't keeping the conversation for the caller. A multi-turn application grows its `messages` array by two entries per turn. The first entry is an `assistant` message that carries the previous response's `content` array without changes. The second entry is the next `user` message. The application then sends the entire array again, including all earlier turns.